"Adoption" names one specific request in Claude API on-demand compaction (beta `compact-2026-09-04`): the first one sent after the `compaction` summary block arrives. Its history loses, from the front, exactly the messages that the compaction request carried, and the block takes first position. Whatever was appended after the compaction request went out remains, with its thinking, and that thinking continues to verify.

```text
before: [messages sent for compaction] [messages appended since]
after:  [compaction block] [messages appended since]
```